Kenji wants his bookkeeping agent to be able to ask another model for a second opinion partway through a turn, without also letting it launch helpers. The `multiagent_20261001` configuration in Claude Managed Agents separates these abilities. It has three members, `advisor`, `subagents` and `workflows`, and each is switched on its own through `type: "enabled"` or `type: "disabled"`.

An enabled `advisor` carries a `model` that the session's primary thread can consult mid-turn, while a disabled one means the agent has no advisor. In the agent returned by `POST /v1/agents` (beta, requiring `managed-agents-2026-04-01` in `anthropic-beta`), Kenji's setup looks like this in the `multiagent` field:

```json
{
  "type": "multiagent_20261001",
  "advisor": {"type": "enabled", "model": "<advisor model id>"},
  "subagents": {"type": "disabled"},
  "workflows": {"type": "disabled"}
}
```